**How long a `Monitor` watch can run (Python Agent SDK)**

A background watch in the Claude Agent SDK for Python has an effective deadline of 1800000 milliseconds at most, even though a request may ask for up to 3600000. With no value given, the deadline is 300000 milliseconds. The input that controls this is `timeout_ms` on the `Monitor` tool, which delivers background events to Claude. The short label that appears in notifications for the watch comes from a separate string input named `description`.

```python
"description": str,
"timeout_ms": int | None,
```